The agent definition is where attached skills live in Claude Managed Agents (beta). At `agents.create()`, the `skills` array sits alongside `name`, `model` and `system`. This TypeScript SDK call attaches Anthropic's pre-built Excel skill by name and a custom skill by its Skills API ID:

```ts
const agent = await client.beta.agents.create({
  name: "Financial Agent",
  model: "claude-opus-5-6",
  system: "You are a financial analysis agent.",
  skills: [
    { type: "anthropic", skill_id: "xlsx" },
    { type: "custom", skill_id: "skill_abc123", version: "latest" },
  ],
});
```